Servers must be fully stopped before you swap databases in a Kubernetes restore of self-hosted Claude Managed Agents. First find the Deployment's name by its role label and print it:

```bash
server=$(kubectl -n cma-server get deployment -l anthropic.com/role=server -o jsonpath='{.items[*].metadata.name}')
echo "$server"
```

A blank result is a cue to verify which cluster `kubectl` targets. After the dispatcher and sandbox pods have been stopped, drop the replicas to zero and allow up to 90 seconds for the pods to be deleted:

```bash
kubectl -n cma-server scale deployment/$server --replicas=0
kubectl -n cma-server wait --for=delete pod -l anthropic.com/role=server --timeout=90s
```